Having multiple AI applications deployed gives an organization a score of 5-6 for its experience with the technology. One that has its initial machine learning (ML) models in production scores 3-4, and one that is still exploring, with no AI experience, scores 1-2. Anthropic's Enterprise AI Transformation Guide uses this progression for the AI/ML maturity dimension of its eight-dimension readiness matrix.